Autocomplete shows nothing when a developer at a climbing gym types `client.beta.memory_stores` in his Python project. He wants the route-setting agent to keep notes on past wall layouts between runs, and he begins to suspect a typo or considers hand-writing the HTTP requests.

The likelier cause is an SDK release that lacks the namespace. Memory stores, the Claude Managed Agents feature that persists small text documents across sessions, are in public beta. When `client.beta.memory_stores` is missing, the remedy is to upgrade to the latest SDK release.

After the upgrade there is no header for him to manage on these calls. The SDK sets `agent-memory-2026-07-22` automatically on all `client.beta.memory_stores.*` calls. He should not add `managed-agents-2026-04-01` to them, because a memory store request with both headers returns a 400.